A client-side fallback state object belongs to a single client. It records which model answered for the beta Claude SDK middleware that retries refusals on a list of models. Reuse is correct across the requests of one conversation, but sharing between clients is not: each client gets its own state. If a state has been shared with a middleware whose fallback list is longer, the SDK reports that the state's index is out of bounds.